In what order did Claude read the files? Did it follow the references to important ones? Did it keep returning to a single file, or never access another? Authors of Agent Skills answer these questions by watching Claude use the Skill in practice, then revise according to what they saw instead of what they had assumed. The four questions correspond to the four signals of how Claude navigates a Skill: unexpected exploration paths, missed connections, overreliance on certain sections, and ignored content.